Benchmark results carry more meaning when Claude is tested on material from your actual work instead of the inputs it invented. You may paste real text for a single item or for all five, asking Claude to update the passing answer to match. One warning applies: whatever you paste ends up saved in the benchmark's skill, so include only what your rules for sharing data permit. Claude Academy's beta course "AI Fluency for Scientists" treats this swap of made-up inputs for real ones as optional.